Each time a cosmetics group launches a brand, its platform engineer creates a Claude API workspace for the brand's product-copy tool. A setup script does most of the work, but the checklist still ends with a manual step: look up the organization's ceilings in a browser, then type in a cap for the newcomer.

The Rate Limits API lets the script take that over. It is the programmatic route to rate limits on Claude Platform, and it does two jobs. It reads the current rate limits of the organization and of its workspaces, and it sets rate limits for workspaces.

The script can read the organization's limits, look at what existing workspaces have, and set the new workspace's value. Workspace limits can't raise the organization's limits. Per-workspace rate limit configuration is not available on Claude Platform on AWS.